A logistics startup's codebase has a small hand-built HTTP helper, with its own retry loop, used for one undocumented API path that has no typed method. Everything else goes through the Anthropic Python SDK.

The helper is unnecessary. The SDK is typed for the documented Claude API, but it can also make requests to undocumented endpoints through `client.get`, `client.post`, and the other HTTP verbs. Options set on the client, such as retries, are respected for these requests, so the `max_retries` value below applies here too.

```python
import httpx2
from anthropic import Anthropic

client = Anthropic(max_retries=5)

response = client.post(
    "/foo",
    cast_to=httpx2.Response,
    body={"my_param": True},
)

print(response.json())
```

Here `/foo` and `my_param` are placeholders for the real path and body field. The call passes `cast_to=httpx2.Response` and reads the result with `response.json()`.